Rashid administers the Anthropic account for a company whose study app lets teenagers chat with an assistant built on Anthropic's API. The safety features for young users keep slipping down the backlog, and a manager remarks that nobody outside the company will ever check.

That assumption is wrong. Under its guidelines for organizations serving minors, Anthropic periodically audits organizations for compliance with the safeguards: additional technical measures, regulatory compliance, and disclosure that users are interacting with an AI system. If an organization has a high violation rate and has not implemented the safety recommendations, Anthropic may ask it to implement them. Rashid can tell the manager that such a request carries consequences, because failing to act on it, or continuing with a high violation rate, may lead to suspension or termination of the account.